Staff at a sports apparel brand use Claude in spreadsheets, Slack, the browser and the terminal, and a developer has been sketching a separate exporter for each place. One integration can replace those sketches.

The Compliance API session endpoints give compliance reviewers the transcripts of sessions that users run in Claude apps and agents. They cover Cowork, Claude Code, Claude Science, Claude for Microsoft 365, the Claude add-ins for Google Docs, Google Sheets, and Google Slides, Claude in Chrome, Claude Tag, and the new projects experience.

Two conditions shape the plan. Only Claude Enterprise organizations can call these endpoints, and coverage of some products is still in beta. Requests authenticate with a Compliance Access Key that has the `read:compliance_user_data` scope.